Missing nothing and handling nothing twice are the two goals when a client rejoins a Claude Managed Agents session. Three steps meet them, named here with TypeScript SDK calls. First, `client.beta.sessions.events.stream(session.id)` opens the live stream, which starts buffering on the server. Second, before touching that stream, the client walks `client.beta.sessions.events.list(session.id)`, handles each processed event and stores its ID in a `Set<string>`. Third, it tails the stream and handles only events whose ID the set lacks, since history and stream overlap while the stream catches up. This sequence is the lossless stream reconnect pattern.